**Q: Gateway's deployed. What order do I do things in to get the whole team's Claude Code using it?**

Rolling out an LLM gateway for Claude Code takes five steps, and each has a checkpoint:

1. Confirm the gateway routes your models.
2. Issue each developer a credential.
3. Test Claude Code against the gateway.
4. Distribute the base URL and credentials.
5. Verify from a developer machine.

The first checkpoint is a minimal request to `POST /v1/messages`, where a `200` with a `content` field shows that the gateway reached the provider. The steps assume the gateway serves the Anthropic Messages API, as most do. Testing Claude Code yourself comes before anything is distributed to developers.